# Pairing session: the apply that lost its connection

Two engineers manage Claude Platform resources with the Anthropic Terraform provider (`anthropics/anthropic`). An apply that creates a workspace has just ended on a dropped connection.

**Dana:** Shouldn't the provider have retried that request?

**Kofi:** It skips retries for most creates after a dropped connection or a server error, because a second attempt could produce two objects. The workspace may exist on Claude Platform even though our Terraform state, the record of what Terraform manages, knows nothing about it.

**Dana:** So I run apply again?

**Kofi:** Look for the workspace first. If it's there and we leave it out of state, the next apply can duplicate it or fail. We import it with its import ID:

```hcl
import {
  to = anthropic_workspace.research
  id = "wrkspc_01AbCdEf23GhIj"
}
```

```bash
terraform plan -generate-config-out=generated.tf
```

After that we fill in whatever `generated.tf` lacks, run `terraform plan` to check it, and finish with `terraform apply`.

**Dana:** I'd like to see the traffic on that apply.

**Kofi:** One environment variable makes the provider log each request and response:

```bash
TF_LOG_PROVIDER=DEBUG terraform apply 2> provider.log
```

**Dana:** Then I'll post `provider.log` in the team channel.

**Kofi:** Read it before you do. In the logged API requests and responses, the provider masks its own credentials and every field that the schema marks as sensitive. A secret sitting in some other field, or quoted in an error message, can still be in the file.